**Lab exercise in Python: grouping Claude system card links by host and path**

This exercise sorts real links to Claude system cards, the documents in which Anthropic describes its models in detail. Predict the group of each link, then run the script.

```python
from urllib.parse import urlparse

cards = {
    "Opus 5.6 + Sonnet 5.6": "https://www.anthropic.com/document/claude-opus-5-6-sonnet-5-6-system-card",
    "Fable 5.2 + Mythos 5.2": "https://www.anthropic.com/document/claude-fable-5-2-mythos-5-2-system-card",
    "Sonnet 5.5": "https://www.anthropic.com/document/claude-sonnet-5-5-system-card",
    "Opus 5.5": "https://www.anthropic.com/claude-opus-5-5-system-card",
    "Fable 5.1 + Mythos 5.1": "https://www.anthropic.com/claude-fable-5-1-mythos-5-1-system-card",
    "Fable 5 + Mythos 5": "https://www.anthropic.com/claude-fable-5-mythos-5-system-card",
    "Haiku 3.5 + Sonnet 3.5": "https://www-cdn.anthropic.com/c7822cdc35ad788ec87e14b3a9d45010f1f86c38.pdf",
}

for name, url in cards.items():
    parts = urlparse(url)
    if parts.netloc == "www-cdn.anthropic.com":
        group = "direct PDF"
    elif parts.path.startswith("/document/"):
        group = "/document/ path"
    else:
        group = "root path"
    print(f"{name}: {group}")
```

**What the output shows.** The first three links land in the `/document/` group. One of them is the card for Claude Opus 5.6, which is also the card for Claude Sonnet 5.6, so a single dictionary entry serves both models.

Version 5.5 splits across groups. Claude Sonnet 5.5 has its own card under `/document/`, and Claude Opus 5.5 has a separate card directly under the site root. A matching version number therefore predicts neither a shared document nor a shared URL form.

The Claude Fable and Claude Mythos cards split as well. The 5.2 card includes `/document/`, whereas the 5.1 card and the version 5 card omit that segment.

Exactly one link reaches the "direct PDF" branch: the Claude Haiku 3.5 and Sonnet 3.5 System Card. No other entry on the Claude Platform "Model cards" page points straight to a PDF file on www-cdn.anthropic.com, and that file name contains no model name, so keep a label beside the link wherever you store it.